Three kinds of data are served by the Claude Enterprise Analytics API: engagement, adoption, and cost. The figures are organization-wide and span Claude products such as chat, projects, and Claude Code. Access requires an Analytics API key, which the primary owner of a Claude Enterprise organization creates in claude.ai. Claude Code activity that runs through Amazon Bedrock is not returned. For organizations with customer-managed encryption keys, some Claude Code and Cowork numbers can be zero or lower than actual use.